An RFP (request for proposal) response that describes an invention can create a patent problem although no sale has closed. Merely offering to sell a product that embodies the invention is enough to be caught, and the rule at work is called the on-sale bar. This warning is given by `/ip-legal:invention-intake`, the first-pass invention screening skill that Anthropic publishes in the ip-legal plugin of its claude-for-legal repository.